**Q: We wrote Security posture comments long before adopting customer-managed encryption keys. Whose key covers those, and what about new ones?**

A comment saved before your key takes effect stays under Anthropic's key. On the Security posture page in claude.ai, the comment is the written answer saved with an attestation, the record of how your organization stands on a security control. With customer-managed encryption keys (CMEK), comments are stored encrypted with your key, but the key might not take effect as soon as you set it up, so even a comment saved shortly after setup can remain under Anthropic's key. The attestation's fields, such as the control, value, dates, and attesting account, are stored but are not encrypted with your key.